**Settings > Limits (Claude API)**

Settings > Limits is where a Claude API organization can see its current usage tier. The usage tier is the level that determines both the organization's rate limit and its monthly spend limit. Since the tier increases automatically from Tier 1 to Tier 4 as the organization reaches certain thresholds while using the API, the value shown at Settings > Limits can change over time.